monday's agents, as described in monday's Claude Marketplace listing, use Claude models and work right where the customer's work lives. The listing draws a consequence from that placement: the agents already know the customer's projects, owners and deadlines. In its words, "With Claude models, monday’s agents work right where your work lives, so they already know your projects, owners, and deadlines."